The Office Telemetry Log, which can list add-in CPU and runtime error events, is stored in a folder on Windows. An admin investigating a Claude for M365 crash or hang first turns on the `EnableLogging` policy, because the log records nothing before that, and then opens this location:

```text
%LOCALAPPDATA%\Microsoft\Office\16.0\Telemetry
```

The log is a Windows-only record.